`storage_capacity_reached` is an HTTP 400 error in the Claude API's beta External Storage endpoints, which manage buckets registered from an organization's own cloud account. It means Anthropic has no room for this External Storage at the moment. The remedy is to contact your Anthropic account team. Its details, `BetaStorageCapacityReachedErrorDetails`, include a `field` string that names the request field at fault:

```
error_code: "storage_capacity_reached"
field: string
```